**Q: Reseller customer, dozens of downstream clients. One Claude Platform user profile per client?**

No, one extra profile handles all of them. A customer who serves Claude to its own customers gets two user profiles on your platform, and you record which is which.

The first profile is for the customer's internal use, the only traffic that onboarding can place under Enterprise Frontier Safeguards (EFS). The second carries the requests from the downstream clients, and those requests go through your workspace without EFS. Treat all of the downstream clients together as a single customer without EFS, which means the second profile stays unmarked rather than being marked as eligible.

If the reseller wants EFS for its clients too, take the question to your Anthropic account team.